**Q: After a Warning under the claude-tag-plugins code of conduct, can I still message the other person on social media, since that's outside the project?**

No. Warning, level 2 of the four enforcement levels in the anthropics/claude-tag-plugins Code of Conduct, requires no interaction with the people involved for a specified period of time, and that covers external channels like social media as well as community spaces. It also rules out unsolicited interaction with those enforcing the Code. This level applies to a violation through a single incident or a series of actions, and the warning carries consequences for continued behavior. Violating its terms may lead to a temporary or permanent ban.